Two fitness app teams merged, and a developer pasted both network spreadsheets into one update of Claude's permitted addresses. Each attempt comes back with a 400.

The IP allowlist Admin API on Claude Platform (beta header `admin-ip-allowlist-2026-10-22`) names the problem in `error.details.error_code`:

- `ip_allowlist_duplicate_range`: two entries describe one network. Keep a single entry for the network shown in `ip_range`.
- `ip_allowlist_range_too_broad`: an added range is wider than `/8` (IPv4) or `/32` (IPv6). Break the one in `ip_range` into narrower ranges.
- `ip_allowlist_too_many_ranges`: the list would grow beyond 1,000. Drop or merge ranges.
- `ip_allowlist_too_many_changes`: more than 450 additions plus removals. Spread them over several requests.
- `organization_type_not_supported`: the endpoints don't serve this kind of organization, for instance one that has left Claude Enterprise. Switch to a Claude Console or Claude Enterprise organization's credential.